Deshawn is sending Claude a dozen pictures from a recorded ticket-refund task at a theater box office. He wants it to be clear which picture belongs to which step, and in what order everything goes.

The playback example in Anthropic's "Best practices for computer and browser use with Claude" (May 13, 2026) shows one layout for the user message. A text block with the user's prompt comes first. A second text block holds the playback context, which explains the demonstration format and is produced by the article's `generate_playback_context` function. Then each step that has a screenshot contributes a text label of the form "[Step N: description]" followed by a base64 JPEG image block. Steps without a screenshot add neither.

```python
content = [
    {"type": "text", "text": user_prompt},
    {"type": "text", "text": generate_playback_context(workflow.steps)},
]

for i, step in enumerate(workflow.steps):
    if step.screenshot:
        content.append({"type": "text", "text": f"[Step {i+1}: {step.description}]"})
        content.append({
            "type": "image",
            "source": {"type": "base64", "media_type": "image/jpeg", "data": step.screenshot},
        })
```